To make capacity follow demand when running Claude Code on its own infrastructure, an organization can use an orchestrator that monitors the queue of sessions. As sessions come in, the orchestrator starts a runner, a process that picks up sessions and launches Claude Code for them, and it stops runners once work is finished. Claude Code self-hosted environments call this on-demand mode.